A freelancer's grant-writing tool for small nonprofits marks a draft as "ready for review" whenever its agent finishes a turn without being declined. One morning a client opens a "ready" draft that the agent never completed. The tool, which runs on Claude Managed Agents, had looked at `stop_reason.type`, found a value other than `refusal`, and moved on.

That single check isn't sufficient. A turn in Claude Managed Agents also counts as refused when `stop_details.type` is `refusal`, whatever `stop_reason.type` holds. In TypeScript, with both values taken from the `session.status_idle` event:

```typescript
function isRefused(
  stopReason: { type: string },
  stopDetails: { type: string } | null,
): boolean {
  return stopReason.type === "refusal" || stopDetails?.type === "refusal";
}
```

The optional chaining covers turns that weren't refused, where `stop_details` is `null`. Only when this function returns `false` can the tool rule out a refusal.